**We have one shared helper that builds params for every Claude call, and it adds `stream` and `fallbacks` by default. Which fields do I need to strip for batch jobs?**

Strip both of those, plus `speed` if the helper ever sets it. A request inside a Claude Message Batch can't set `stream`, `speed` or `fallbacks`. The fourth restriction concerns a value rather than a whole field: `max_tokens` is fine in a batch request, but `max_tokens: 0` isn't allowed. A `params` object like this one avoids all four:

```typescript
params: {
  model: "claude-opus-5-6",
  max_tokens: 16000,
  messages: [{ role: "user", content: "Explain quantum computing basics" }],
}
```

Async tools (the wait tool, or `status` on a `tool_result`) are also unavailable in the Message Batches API.